Sending a prompt through the Claude Messages API or a Claude Code session is the first condition for having an Anthropic reviewer's view of it recorded, but it is not the last. The API or feature used must be eligible for zero data retention (ZDR). The product or platform must be listed as covered in the Surface eligibility table. No exclusion may apply, such as the one for data in customer-owned storage on Claude Platform. Prompts and responses that pass these checks are what Access Transparency calls covered content.